A five-minute checklist for preflight checks and debugging accompanies the Claude skill for building custom iOS video sessions with the Zoom Video SDK. That skill, `zoom-video-sdk-ios`, belongs to the partner-built Zoom plugin in Anthropic's `knowledge-work-plugins` repository, and its "Operations" heading points to the checklist, which is the file named `RUNBOOK.md`.